**Q: After the Cookbook's chief of staff agent finishes, how do I look back over what happened? Is there an SDK function for a timeline view?**

The Claude Cookbook notebook uses `visualize_conversation(messages)`, which displays the conversation timeline as HTML. It is a helper from the notebook's own `utils.agent_visualizer` module, so import it from there and not from the Python `claude_agent_sdk` package. Pass it the `messages` value returned by `send_query()`, the notebook's function for running the agent:

```python
from utils.agent_visualizer import visualize_conversation
from chief_of_staff_agent.agent import send_query

result, messages = await send_query(
    "/budget-impact hiring 3 senior engineers. Save your insights by updating the 'hiring_decision.md' file in /output_reports or creating a new file there",
    output_style="executive",
)
visualize_conversation(messages)
```

The timeline shows task descriptions and prompts, with visual separators marking where subagent delegation starts and completes.